So that the output of analytics instrumentation work can be version-controlled alongside the code, a plugin in the Claude plugin marketplace writes everything it produces to one folder. A developer looking for those artifacts after running the Product Tracking Skills plugin will find all of them in the `.telemetry/` directory.